**Rate Limit - Input Tokens** and **Rate Limit - Output Tokens** sit beside the token and request charts on the Claude Console's Usage page (platform.claude.com/spending/api-usage). Each one plots metrics for a given Claude API rate limit, such as one model's. Both show the hourly maximum tokens per minute and the current per-minute rate limit, and the input chart's maximum counts uncached input tokens. They reveal headroom for growth, periods of peak use, and which rate limits to request.